An irrigation planner for orchards calls several Claude models, and its developer keeps a lookup table of how many tokens each may spend reasoning before it answers. With newer models added, some calls come back as 400 errors.

The table fills in `budget_tokens`, a fixed budget for extended thinking, where the model reasons before replying. On Fable / Mythos 5/5.1/5.2, Opus 4.6+ and Sonnet 4.6+, the Claude API's recommended mode is adaptive thinking, which takes no token budget. `budget_tokens` is removed on Fable / Mythos 5/5.1/5.2, Opus 4.7+ and Sonnet 5+, where sending it returns a 400. On Opus 4.6 and Sonnet 4.6 it is deprecated.

For all of these models the Python SDK call drops the budget:

```python
response = client.messages.create(
    model="claude-opus-5-6",
    max_tokens=16000,
    thinking={"type": "adaptive"},
    messages=[{"role": "user", "content": "Plan this week's watering for block C."}]
)
```